**`?page=` on the Managed Agents events URL**

`page` is the query parameter that requests the next page of polled session events in Claude Managed Agents, a beta feature of the Claude API. Events fetched by GET from `/v1/sessions/$SESSION_ID/events` are paginated, and appending the parameter with a value such as `page_abc123` asks for the following page. In this cURL call, `HEADERS` is the bash array of common headers: `Content-Type`, `x-api-key`, `anthropic-version: 2026-10-21` and `anthropic-beta: managed-agents-2026-04-01`.

```bash
curl "https://api.anthropic.com/v1/sessions/$SESSION_ID/events?page=page_abc123" "${HEADERS[@]}"
```